Before each release, a parking-payments team runs a Python checklist script. One line is still manual: asking a colleague whether the addresses that receive Anthropic's alerts are correct and switched on.

Those addresses are organization webhook endpoints, in beta on the Claude API, and the Python SDK can read them through the Admin API. With an Admin API key in the `ANTHROPIC_API_KEY` environment variable, the check looks like this:

```python
import anthropic

client = anthropic.Anthropic()

endpoints = client.beta.organization.webhooks.list()

for endpoint in endpoints:
    print(f"{endpoint.id}: {endpoint.url} ({endpoint.state})")
```

Each printed line shows an ID starting with `wep_`, the destination URL, and a state of `enabled` or `disabled`. The state is worth printing because Anthropic doesn't announce when it disables an endpoint. The SDK sends the required `anthropic-beta: webhooks-2026-10-07` header, so the script sets none.